**Q: How does a company end up with critical code that almost nobody understands?**

According to Anthropic's Code Modernization Playbook, knowledge about legacy systems leaves in two ways. Documentation is often lost over time through staff turnover and organizational changes. The original designers and implementers have also often moved on, taking with them the contextual knowledge that made the systems comprehensible. What remains is critical business logic trapped in code that few people understand and even fewer can modify safely. The playbook describes this loss as part of legacy engineering practices, which it identifies as the root cause of the trends blocking digital transformation.